**Q: I want to pause my Claude Managed Agents deployment over the holidays. When I unpause it, the missed runs are simply dropped, correct?**

Correct. Unpausing a scheduled deployment resumes from the next occurrence, with no backfill of the runs it missed. Pausing suppresses future triggers and sets `paused_reason`, but sessions that are already running continue, and manual runs are still allowed. Choose pause over archive for a break, because archiving a deployment is terminal.

A manual run fires immediately:

```
POST /v1/deployments/:id/run
```

In Claude Managed Agents, that call is also a way to test a deployment before committing to its schedule.